How much bookkeeping does an aquarium-care helper need? Its author plans a list of every Claude reply and every water-chemistry lookup, plus a check for when to stop asking.

The tool runner in Anthropic's SDKs (beta) already does that work when left alone. After each turn in which Claude calls a tool, the runner adds the assistant message and any tool results to its own message history, then sends the next request. Once a response contains no tool calls, the loop ends. In Python, a loop body that only reads is enough:

```python
runner = client.beta.messages.tool_runner(
    model="claude-opus-5-6",
    max_tokens=1024,
    tools=[get_water_targets],
    messages=[{"role": "user", "content": "What pH suits neon tetras?"}],
)

for message in runner:
    print(message.stop_reason)
```

This automatic behavior holds only while your loop body leaves the message history unmodified.